Five to ten of the top similar trials, each shown with NCT ID, title, phase, status and key findings, fill the Similar Clinical Trials part of one Anthropic-published template. Ahead of it comes Intervention Overview, giving type, indication, description and mechanism of action. Five more headings follow: FDA Regulatory Pathway, FDA Guidance Documents, Study Design Recommendations, Key Insights and Recommendations, and Next Steps. These seven headings form the research summary template of the clinical-trial-protocol-skill in the anthropics/life-sciences repository.